An engineering manager at a media company decides that her teams should use a narrower list of models in Claude Code. Her administrator dreads visiting or scripting changes to dozens of laptops and wonders how the new rule would actually hold once set.

With the Claude apps gateway, Anthropic's self-hosted control plane introduced on June 29, 2026 for Amazon Bedrock and Google Cloud, the change is made in one place. Administrators define managed settings once on the server. Allowed models and default settings can both be adjusted centrally.

The policy then takes effect in two ways. Clients receive it at sign-in, and the gateway enforces it on every request. Anthropic presents this as a replacement for the earlier practice on these platforms of manually pushing settings to every laptop.